Priyanka manages inventory for a chain of garden centres, and the stock records live in a database her IT team hosts on Cloud SQL for SQL Server. She already uses Claude and wants to know whether there is a ready-made way to connect it to that database.

The Claude marketplace lists a plugin for this purpose, named Cloud SQL SQL Server. Its listing describes what it does in one line: "Connect to Cloud SQL for SQL Server". That is the database service her records are on, so the plugin matches her need. The listing also carries the label "Anthropic verified".

To find it, Priyanka opens https://claude.com/marketplace/plugins/cloud-sql-sqlserver. She sends that address to her IT colleague, noting the plugin's name, Cloud SQL SQL Server, and its Anthropic verified label.